**Update Environment with curl on the Claude API**

Update Environment, a beta method, is called directly on the Claude API at `https://api.anthropic.com/v1/environments/$ENVIRONMENT_ID`. The curl command below sets a new description. It sends a JSON content type, the API version `2026-10-21`, the beta header value `managed-agents-2026-04-01` and the API key as a bearer token.

```bash
curl https://api.anthropic.com/v1/environments/$ENVIRONMENT_ID \
    -H 'Content-Type: application/json' \
    -H 'anthropic-version: 2026-10-21' \
    -H 'anthropic-beta: managed-agents-2026-04-01' \
    -H "Authorization: Bearer $ANTHROPIC_API_KEY" \
    -d '{
          "description": "Python environment with data-analysis packages."
        }'
```